Verifying an encryption key and attaching it to a workspace in the Claude Console is the procedure for one platform of the Anthropic Terraform provider. In that flow, Terraform's part is applying the `anthropic_external_key` resource, and the two console steps follow it. The platform that the provider block uses determines whether this applies, and the platform in question is Claude Models on Google Cloud (Anthropic managed).